A warehouse inventory assistant built on the Claude API sometimes reported stale stock counts, so its developer added "verify twice before answering" to the system prompt. The next invoice was far higher, though the prompt had grown by only four words.

Instructions like this are expensive because of the work they set off. In measured benchmark evals, "verify twice" raised per-case cost by 48%. The extra spend came from duplicate lookups and from re-deliberation, meaning the same question was reasoned through again.

The developer should open saved transcripts and look for the stock-lookup tool being called repeatedly for one item. Running the app's eval with and without the line then shows whether the second check buys any quality. The 48% figure describes the shape of result to expect, and the warehouse app's own number has to be re-measured on its own eval.